`Anthropic::Errors::APITimeoutError` is the exception that the Anthropic Ruby SDK raises when a request to the Claude API times out. It is a subclass of `Anthropic::Errors::APIConnectionError`, and its `cause` holds the underlying exception. A timeout counts as a retryable error: by default the SDK retries requests that time out, up to two times, which makes three attempts in all. The `max_retries` option configures or disables those retries.